The night before a deadline, a bid writer rereads her opening paragraph and finds three polite sentences that say nothing about the client. One starts, "We are pleased to submit this proposal for your consideration."

Tribe AI's Brand Voice plugin for Claude Cowork rewrites that opening in the enterprise proposal executive summary example of before-after-examples.md. The enforced version begins with the client's own metrics: 2,400 leads per quarter, a 12-person sales team and 18% conversion against a 24% benchmark. It removes filler so that every sentence carries information. It then states specific numeric outcomes, such as +31% win rate, and a clear timeline: "Implementation takes 3 weeks. ROI breaks even at week 6." The annotations label these changes Data-driven, Direct and Confident. Every figure belongs to a fictional B2B SaaS scenario, so the writer would substitute real data from her own context.